`cache_control` enables automatic prompt caching when it appears at the top level of a Claude API request. The TypeScript SDK call below targets `claude-opus-5-6` with `max_tokens` of 16000, passes a large document held in `largeDocumentText` as the system prompt, and asks for a summary in the user message. The API caches the last cacheable block.

```typescript
const response = await client.messages.create({
  model: "claude-opus-5-6",
  max_tokens: 16000,
  cache_control: { type: "ephemeral" },
  system: largeDocumentText,
  messages: [{ role: "user", content: "Summarize the key points" }],
});
```